Writing a budget proposal for an audiobook production tool, a developer keeps confusing two similar-sounding ways to run Claude Managed Agents and cannot remember which one needs more machines.

The names settle it, because each says what you host. Sandboxes are the isolated workspaces where an agent's tools run. The service is the API, the agent loop, and the storage for agents, sessions, and session history.

| Option | Sandboxes | Service | Model |
| --- | --- | --- | --- |
| Cloud sandboxes (default) | Anthropic | Anthropic | Anthropic |
| Self-hosted sandboxes | You | Anthropic | Anthropic |
| Self-hosted Managed Agents | You | You | Anthropic, or a provider that you choose |

If the team changes nothing, it gets cloud sandboxes and hosts none of the three. Self-hosted sandboxes move the tool workspaces to the team, while Anthropic keeps the service and the model. Self-hosted Managed Agents extends that by moving the service too.